**I pay for Claude already, so why is the Console asking me for money?**

*My Claude subscription is active and paid up. I signed in to the Claude Console to try the API and it wants me to add credit. That has to be a mistake, right?*

It isn't a mistake. Use of the Anthropic API is billed separately from a Claude plan, so the Claude Console can ask for credit even from someone who already pays for Claude. You add that credit on the Console's Billing page.

Check which plan you have first, though. Max, Ultra, and Team plans come with monthly API credits, and you claim those by linking a Console organization to your plan.